# How to Write a Basic Delegate for the Zoom Video SDK on Windows

`IZoomVideoSDKDelegate` is the C++ interface whose callback methods the Zoom Video SDK for Windows calls when events occur. The steps below follow the delegate methods reference in the Zoom plugin, a partner-built Claude plugin for planning, building and debugging Zoom integrations.

1. **Copy the template.** The reference supplies a class declared as `class MyDelegate : public IZoomVideoSDKDelegate` and advises copying it and implementing all methods. All 80+ must be present, even with empty bodies.
2. **Narrow the focus.** For basic functionality, concentrate on session, user, video and audio events.
3. **Consult the short list.** Ten callbacks are named most important: `onSessionJoin`, `onSessionLeave`, `onError`, `onUserJoin`, `onUserLeave`, `onUserVideoStatusChanged`, `onUserAudioStatusChanged`, `onChatNewMessageNotify`, `onUserShareStatusChanged` and `onVideoCanvasSubscribeFail`.
4. **Fill in setup and cleanup.** Start audio/video and subscribe to self in `onSessionJoin`. Clean up resources in `onSessionLeave`, clean up user resources in `onUserLeave`, and handle errors in `onError`.
5. **Put video subscription in the right place.** Use `onUserJoin` to track new users, and do not subscribe to video there. Subscribe in `onUserVideoStatusChanged`.

This excerpt shows four of the overrides, with comments marking the work for each:

```cpp
void onSessionJoin() override {
    // start audio/video, subscribe to self
}

void onError(ZoomVideoSDKErrors errorCode, int detailErrorCode) override {
    // handle errors
}

void onUserJoin(IZoomVideoSDKUserHelper* helper,
                IVideoSDKVector<IZoomVideoSDKUser*>* userList) override {
    // track new users; do not subscribe to video here
}

void onUserVideoStatusChanged(IZoomVideoSDKVideoHelper* helper,
                              IVideoSDKVector<IZoomVideoSDKUser*>* userList) override {
    // subscribe to video here
}
```